A hotel group's marketing director, Tobias, has been typing the same travel questions into one assistant after another to see whether his properties come up. He wants a single place to look, and he needs to know which assistants that place would cover.

OpenLens, a plugin in the Claude marketplace that measures how a brand appears in AI-generated answers, names seven platforms. Once it is connected to Claude, a user can check a brand's visibility across ChatGPT, Perplexity, Google AI, Gemini, Grok, Claude, and DeepSeek. Google AI and Gemini appear as separate entries, and Claude is both the place where OpenLens is connected and one of the platforms being measured.

Tobias can make the connection by selecting "Add to Claude" at claude.com/marketplace/plugins/openlens, and then check the hotel brand across all seven.